**We hit `storage_profile_still_required` on a Workspace. If I detach everything that's there, will the error go away?**

That depends on what the existing storage is used for. This HTTP 400 comes from the Claude API's beta External Storage feature (buckets in your own cloud account). It means the storage in your request is bound to a different user profile from storage the Workspace has attached, or from active or draining storage the Workspace once had for safeguards data. Detaching storage that the Workspace uses only for transcripts clears the error. Detaching safeguards storage does not, and in that case you need to use a new Workspace.